The running averages printed by `evaluate_retrieval` in the recorded Level 3 run of the Claude Cookbook's retrieval augmented generation (RAG) guide (July 2024) started higher than they later stood. After 10 questions, precision was 0.50, recall was 0.80 and MRR (Mean Reciprocal Rank) was 1.00. After 50 questions the same measures were 0.44, 0.70 and 0.88. These figures come from a run with older models, Claude 3 Haiku generating and Claude 3.5 Sonnet judging, and absolute values will differ on current models.